Two events put a claude.ai chat beyond the reach of a Claude Enterprise compliance reviewer: someone removes it with the Compliance API, or the organization's retention window runs out. A chat in that state is called hard-deleted, and it is not retrievable. The window comes from the organization's own retention policy, which governs how long chat, file and project content is held.